The workflow path of clinical-note-extract, a skill in Anthropic's experimental Claude for Healthcare plugin, tops out at a few dozen notes per call, because note text rides inline in the workflow's `args` and is bounded by how much text the orchestrator can emit. Larger corpora go through the runner, which accepts environment variables such as `NE_CONCURRENCY` and `NE_MODEL`:

```
bun <skill-dir>/scripts/batch.ts <notes-dir> <schema.json> [out.jsonl]
NE_CONCURRENCY=12 NE_MODEL=sonnet bun .../batch.ts ./notes ./schema.json records.jsonl
```